**Q: We manage our setup with scripts, so I assumed I could handle the whole life of a Claude Tag Bundle over the API, deletion included. Is that right?**

Only partly. A Claude Tag Bundle, the named set of access (connectors, Plugins, repositories, credentials, and domains) that Claude can use in a Slack channel or workspace, can be created and edited in either place: claude.ai or the Claude API's beta organization endpoints. Two operations are limited to claude.ai. Changing the Bundle's connectors can be done only there, and so can deleting the Bundle. Your scripts can cover creation and edits, but plan on someone opening claude.ai whenever connectors need to change or a Bundle has to be removed.